On Monday morning, an incident responder named Rashid has several odd reports from different corners of his company. Each looks minor alone. He suspects they come from the same attacker but has no way to see them together.

Doppel's Threat Intelligence is described for this problem. Doppel is a social engineering defense platform powered by Claude, and its Claude Marketplace listing says Threat Intelligence links isolated signals into a single campaign. A signal is one piece of evidence, and a campaign is the connected effort behind many such pieces. The purpose, per the listing, is "a full picture of attacks targeting your business." The listing adds a second step: the customer uses that intelligence to strengthen its defenses. For Rashid, Doppel's claim means viewing related reports as one campaign, then applying what that view shows to the company's protection.